The first instruction of the investigation-memo skill, in Anthropic's `employment-legal` plugin, tells Claude to load the `internal-investigation` reference skill and run its Mode 4, titled "Draft or update memo". That reference skill holds the detailed memo structure, the credibility-assessment framework and the update rules. The investigation-memo skill says to load it before doing substantive work on the privileged memo.